**`inferenceGatewayAuthScheme: "sso"` is deprecated (Claude Desktop on 3P)**

The value `sso` of `inferenceGatewayAuthScheme` is deprecated in Claude Desktop on third-party (3P), the deployment that can send model requests through an LLM gateway you host. Its replacement is a different key, `inferenceCredentialKind`, set to `interactive`. The original value keeps working, and no end date has been set.

```
Deprecated:  inferenceGatewayAuthScheme: "sso"
Replacement: inferenceCredentialKind: "interactive"
```